**So with Workload Identity Federation, my CI job just sends GitHub's token along with each Claude API request, right?**

Not quite, because two different tokens are involved. The first is the identity token that GitHub signs for a GitHub Actions workflow run. It describes the run, including the repository and what triggered it. The second is an Anthropic access token, which is the credential your job uses on Claude API calls.

Workload Identity Federation (WIF) is the exchange between them: the workflow hands over GitHub's identity token and receives a short-lived Anthropic access token, provided the token's claims match a federation rule you configured. Both credentials are short-lived. GitHub's token expires roughly 5 minutes after issuance, and a federation rule sets the access token's lifetime with `token_lifetime_seconds`.